**Q: The Terraform model listing from Anthropic shows two token numbers per model. What is the difference between them?**

Each item from the `anthropic_models` data source in the Anthropic Terraform provider has two read-only Number attributes that measure different limits. `max_input_tokens` is the model's maximum input context window, counted in tokens. `max_tokens` is the highest value that the `max_tokens` parameter can take when you use that model.

So if you want to know how large an input the model's context window can hold, read `max_input_tokens`. If you are choosing a value for a request's `max_tokens` parameter, the item's `max_tokens` attribute gives the ceiling for that particular model.